A developer building an internal dashboard notices something odd. When she fetches one saved item from her agent's memory store, the response follows one shape, and when she lists, creates or updates items, it follows another. She had planned to fetch everything twice to be safe.

The difference comes from the optional `view` query parameter on the Claude API's beta memory store endpoints. Its type is `BetaManagedAgentsMemoryView`, and it decides whether a `memory` or `memory_version` in the response includes its `content`. The default depends on the operation: retrieve operations default to `full`, while list, create and update operations default to `basic`.

She can set `view` herself rather than rely on the default. On the Retrieve a Memory Version endpoint, leaving it out gives `full`. On a list operation, choosing `full` limits each page to at most 20 items.